To let an agent see her code, a robotics lab's engineer planned to have it clone the project as its first instruction, with the access token typed into the chat message.

Claude Managed Agents can mount the repository as part of creating the session. In the TypeScript SDK, add a `github_repository` entry to the `resources` array of `client.beta.sessions.create`:

```typescript
const session = await client.beta.sessions.create({
  agent: { type: "agent", id: agent.id, version: agent.version },
  environment_id: environment.id,
  async_tools: { type: "enabled" },
  resources: [
    {
      type: "github_repository",
      url: "https://github.com/owner/repo",
      mount_path: "/workspace/repo",
      authorization_token: process.env.GITHUB_TOKEN,
      checkout: { type: "branch", name: "main" },
    },
  ],
});
```

The `url` identifies the repository, and `mount_path` sets where it is mounted, here `/workspace/repo`. The token travels in `authorization_token`, read from the `GITHUB_TOKEN` environment variable, while `checkout` selects the `main` branch. Both `agent` and `environment` must be created beforehand.